**Briefing: reading a finding in CLAUDE-SECURITY-RESULTS.md**

CLAUDE-SECURITY-RESULTS.md is the prose report produced by the Claude Security plugin for Claude Code. Its spec assumes a busy engineer who owns the code and has about ninety seconds to decide whether to act on each finding. Every finding follows one template, under a heading like this:

```markdown
### F1 — <title> (HIGH, confidence medium)
```

- **Impact** comes first because it decides priority. It says what an attacker gets.
- **Where** gives `path/to/file.py:123`, the function and the CWE id.
- **Link to the change** appears only in a changes or commit scan.
- **What** names the untrusted source, the dangerous operation, and why nothing in between stops it.
- **Exploit scenario** is a concrete walk-through of what the attacker sends, what happens and what they get.
- **Preconditions** lists what must be true, such as authentication or a non-default config. An empty list means none.
- **Fix** addresses the root cause at the sink, not a patch at one caller.
- **Verification** reads "<n>/3 lens verifiers confirmed."

The `F<n>` label is the finding's `id`, copied exactly from `findings.json`. Findings arrive already in report order, so the writer never renumbers, reorders or invents an id, and a report may jump from F2 to F4. Such a gap is a candidate that the verification panel did not keep under that id. It may be called rejected only when a complete panel refuted it. That word is forbidden when coverage.adversarialCasualties, coverage.preExisting or coverage.lostCandidates names the candidate.